Subscription in MCP Events, the Model Context Protocol's Beta extension for upstream events, requires an event name and arguments. The client has to use one of the delivery modes that the event type lists. The cursor, a position in the event stream, can be `null`, which means "start from now". A first request in poll mode has this shape:

```
events/poll {name, arguments, cursor: null}
```